**`resources.list` then `resources.update` (Claude Managed Agents sessions, Ruby SDK)**

`client.beta.sessions.resources.list` and `client.beta.sessions.resources.update` work as a pair when the token of a GitHub repository mounted on a Claude Managed Agents session (beta) is rotated. Listing supplies the resource's ID, and updating writes the new token to that resource. The update below carries `authorization_token` alone; `url` and `mount_path` are not sent again. The code reads `listed.data.first`, so it targets the first resource in the list.

```ruby
listed = client.beta.sessions.resources.list(session.id)
repo_resource_id = listed.data.first.id

client.beta.sessions.resources.update(
  repo_resource_id,
  session_id: session.id,
  authorization_token: "ghp_your_new_github_token"
)
```